REVIEW.md in Anthropic's anthropic-sdk-rust repository has rules for hand-written Rust code, two of which deal with data from outside the program. Reviewers report as "Important" any `unwrap`, `expect`, indexing or `panic!` on what the API, the network, a file or the environment gives. They also report outside JSON read with `serde_json::from_*` into a `Value` or a caller's type, where `crate::wire` has the reader.